Mechanics at a marina query a 200k-token outboard-engine manual through a tablet app. The developer has been timing replies with a stopwatch to guess whether the manual is being reused or processed from scratch.

Every Claude Messages API response already reports this. With prompt caching enabled through `cache_control`, two usage fields track how well the strategy works. `cache_read_input_tokens` gives the tokens retrieved from cache, and `cache_creation_input_tokens` gives the new tokens written to cache. In the Python SDK, `print(response.usage.model_dump_json())` displays them, where `response` is the result of `client.messages.create`.

Suppose the manual is already cached and a mechanic types a 50-token question. The usage then shows:

- `cache_read_input_tokens`: 200,000
- `cache_creation_input_tokens`: 0
- `input_tokens`: 50

Those add up to 200,050 tokens. The whole manual came from cache, nothing new was written, and only the question after the last breakpoint counted as uncached input.